Every service behind the gateway at Lucia's insurance brokerage expects a bearer token. When she tested Claude in Word, the gateway rejected the token, so she began writing a rewrite rule to copy it from one header to another.

She can drop the rule. The Claude Office add-ins (Claude for M365) can send an LLM gateway's authorization token in either of two headers. The default is `x-api-key`. One setting in the add-in manifest switches it to `Authorization: Bearer`:

```
gateway_auth_header: authorization
```

After the switch, Lucia should check the gateway's CORS preflight response. `Access-Control-Allow-Headers` has to list `authorization` explicitly, because the `*` wildcard does not cover the `Authorization` header under the Fetch specification.